The Claude commerce agent repository from Anthropic comes with reference implementations for building each of its agents, consumer and merchant, on Claude's frameworks. The Messages API gives direct model access for full control over the agent loop. The Claude Agent SDK provides the same agent loop and tools that power Claude Code, in Python or TypeScript, for teams that want to build the harness themselves. Claude Managed Agents is a composable suite of APIs for building production agents without managing infrastructure.